**Left-out response: nothing in the message for the call**

With async tools on the Claude Messages API, "nothing for the call" is the simplest case after an application leaves a Claude response, such as an empty one, out of `messages`. The last `user` message still ends the conversation and has no `tool_result` block for the call in question. The application adds the call's new result to that message. The step is the same for a running result (`status: "running"`) and for a final result that carries the outcome.